A developer at a sports-statistics site swapped the agent behind her match summaries. In one Terraform apply she removed the old agent, added a new one and repointed every deployment at the new agent. The plan looked harmless. Afterwards, all the deployments were archived.

This is how the Anthropic Terraform provider behaves. Destroying or replacing an agent archives every deployment that belongs to that agent. The archiving is permanent, and the Terraform plan gives no sign of it.

Repointing the deployments in the same apply doesn't save them, because Terraform by default destroys the old agent first. Keeping them takes two applies. The first adds the new agent, points the deployments at it and turns off the old agent's deletion protection. The second, run only after the first succeeds, removes the old agent's resource block.